Claude Models on Google Cloud (Anthropic managed) gained fast mode for Claude Opus 5.6 on December 21, 2026. Fast mode produces faster output and is charged at premium pricing. A developer opts in by setting `speed` to `"fast"` on a request to the model:

```json
{
  "speed": "fast"
}
```